A ski resort's data center loses power during a storm, taking down the service that approves staff prompts to Claude. The developer on call needs to know whether employees are locked out or getting through unchecked.

The answer is whichever option the resort chose in the failure handling setting of Inference hooks, the Claude Enterprise feature that consults its AI security server. When that server is unreachable, returns an error or misses the verdict timeout, the setting either blocks the request or allows it without inspection.

A long outage goes further. Sustained failures attributable to the server trip a circuit breaker, after which Anthropic stops contacting the server and applies the failure handling setting to every request. Once the server returns verdicts again, the breaker can reset automatically.